A QA tester for an online auction platform files a bug: a seller's presentation was cut off without the seller clicking anything, yet the app still believes the seller is presenting. The developer's code updates its state only when the stop button is pressed.

The missing piece in the Zoom Video SDK for Web is the `passively-stop-share` event, emitted when the local user is forced to stop sharing. Its payload is the reason. In the partner-built Zoom plugin of Anthropic's knowledge-work-plugins repository, the example class `ScreenShareManager` tracks the outgoing share with an `isSharing` flag, and it listens for this event to set the flag back to false:

```javascript
this.client.on('passively-stop-share', (payload) => {
  console.log('Forced to stop sharing. Reason:', payload);
  this.isSharing = false;
});
```

With such a listener, the flag is reset even when the app's own stop routine never ran.